The Wealthbox connector for Claude covers the day-to-day records held in Wealthbox, a CRM for financial advisors and wealth management firms. Through it, users can search and update contacts, review and add notes, and track opportunities across their pipeline. They can also manage projects and workflow templates, look up or create tasks, and check calendar events and meetings tied to any client.